Designs made on claude.ai can use the components a team actually maintains in React, once those components are published there as a Design System artifact. Claude Code does the publishing from the design system's repository. Start a session in that repository and enter `/design-sync` at the prompt, either alone or followed by a hint. For a system called Acme DS, the hinted form is `/design-sync Acme DS`.